`plugin_errors` is an array in the report returned by Validate Plugin Marketplace Archive, part of the Claude Plugins API for Claude Enterprise organizations without HIPAA readiness enabled. It has one entry for each plugin that a synchronization into claude.ai would skip entirely. An entry gives `name` as declared in `marketplace.json`, `error` explaining the skip, and `error_code`, the stable value to branch on. Its shape, with placeholder `error` and `name` values:

```json
{
  "error": "error",
  "error_code": "marketplace_sync_plugin_missing_manifest",
  "name": "name"
}
```